**I'm on call and the Claude API is rejecting requests for ramping too fast. What's the runbook?**

A ramp limit caps how quickly your organization's token usage on a model can grow, and exceeding it returns a 429 error. Recover in three stages:

1. Read the `retry-after` header and wait at least that many seconds before retrying.
2. Hold traffic at a level where requests succeed.
3. Increase from there by no more than one step per minute.

The step is the amount you can go above your recent per-minute peak each minute. It varies by model and can change, and the error message usually states it. The ramp limit rises as successful usage grows, until it reaches your rate limit, which is why a steady climb works.